**Every Claude Managed Agents call from my curl scripts succeeds except the memory store ones, which return 400. Same key, same version header. What should I check?**

Look at the `anthropic-beta` header on the failing requests. If it carries both `managed-agents-2026-04-01` and `agent-memory-2026-07-22`, that pairing is enough to cause a 400 on a memory store endpoint. The memory value replaces the general Managed Agents value on those endpoints and is never added to it. Send it alone:

```
anthropic-beta: agent-memory-2026-07-22
```

If your scripts share one set of default headers, override the beta value for memory store calls and leave `managed-agents-2026-04-01` for agents, sessions and the other resources that use it. With the SDK you don't manage this by hand, because `client.beta.memory_stores.*` calls get `agent-memory-2026-07-22` set automatically.